**Worked example: the same result hook in Python and TypeScript**

A team builds a web agent on the browser toolset, a beta feature of the Anthropic Python and TypeScript SDKs. A toolset needs a driver, the class that operates the browser or desktop. The team first surveys partner drivers. Browser Use and Browserbase's Stagehand driver cover the browser toolset, E2B has drivers for both the browser and computer toolsets, and Daytona's driver is for the computer toolset. None fits, so the team writes its own class, `MyBrowser`.

The goal is to log each call's ID and pass page text through the team's `redact` function. In Python:

```python
class TracedBrowser(MyBrowser):
    def execute(self, context, name, input):
        result = super().execute(context, name, input)
        call_id = context.tool_use.id if context.tool_use else "-"
        log.info("%s %s", call_id, name)
        return redact(result) if name == "get_page_text" else result
```

In TypeScript, the context type is imported from the toolsets helper path, and the name and input types from the beta resources path:

```typescript
import type { BetaToolsetCallContext } from "@anthropic-ai/sdk/helpers/beta/toolsets";
import type {
  BetaBrowserMemberInput,
  BetaBrowserMemberName
} from "@anthropic-ai/sdk/resources/beta";

class TracedBrowser extends MyBrowser {
  protected override async execute(
    ctx: BetaToolsetCallContext,
    name: BetaBrowserMemberName,
    input: BetaBrowserMemberInput
  ) {
    const result = await super.execute(ctx, name, input);
    log.info(`${ctx.toolUse?.id ?? "-"} ${name}`);
    return name === "get_page_text" ? redact(result as string) : result;
  }
}
```

The call ID is `context.tool_use.id` in Python and `ctx.toolUse?.id` in TypeScript. Both versions branch on `name`, the member (the individual action) being called, so only `get_page_text` results change. One job remains before use. An `execute` override causes every default-on member to be offered to Claude, so the team disables the members `MyBrowser` can't serve through the `configs` option.